**Q: I'm new to Snapchat advertising. I know what the business wants, but I don't know how to turn that into an actual campaign. Can the Snapchat Ads – Automations.app plugin help with that step?**

That step belongs to snapchat-ads-campaign-planning, a skill in the Snapchat Ads – Automations.app plugin listed in the Claude marketplace. You start from a business goal, and the skill turns it into a Snapchat Ads campaign brief. According to the listing, the brief has four parts: an objective, an ad-set optimization goal, a KPI (key performance indicator) and a landing experience. Note that the optimization goal is stated for the ad set, listed separately from the objective.